A sales operations analyst keeps her account notes in shared documents, her customer history in her inbox and her team's decisions in chat threads. When she asks an AI assistant for help without any of that material, she suspects that it can only guess at what her accounts look like. Anthropic's on-demand webinar "Claude Cowork in an Hour: Where do I start?" addresses this gap. One of its listed topics is how to give Claude access to a user's actual work, and Anthropic names Drive, email and Slack. The stated reason is that Claude should be "working with real context, not guessing." For the analyst, that topic matches the three places where her material lives. She can watch the hour-long Claude Cowork session without preparing anything, since Anthropic lists no prerequisites and no setup.